SAMI is the sales agent in Cox Communications' "ami" suite, running on Claude through Amazon Bedrock. Anthropic's case study of June 29, 2026 described new SAMI capabilities that were then in development: a seller could dictate notes between visits, and the system would enrich the sales opportunity and update Salesforce. The wider "ami" suite also reaches further down the funnel, where it helps order-fulfillment specialists organize and execute their work.